The platform team at a furniture-assembly marketplace has set up a gateway for Claude API traffic, and a developer wants his terminal experiments to go through it too. He considers wrapping every command in a rewrite script.

No wrapper is needed, because the Anthropic CLI (`ant`) lets him override the host directly. He can set the `ANTHROPIC_BASE_URL` environment variable to the gateway's address, or pass the address with the `--base-url` flag.

One interaction deserves attention if he also uses profiles, the saved logins made by `ant auth login`. From `ant` 2.17.0, a request made with `--profile <name>` ignores `ANTHROPIC_BASE_URL`, along with `ANTHROPIC_API_KEY` and `ANTHROPIC_AUTH_TOKEN`. When the profile is named through the `ANTHROPIC_PROFILE` variable instead, `ANTHROPIC_BASE_URL` still applies.